Checking the spend limits of a few specific people does not require paging through a whole Claude Enterprise organization. Collect their tagged user IDs, which begin with `user_`, up to a maximum of 100, and pass them to the Claude API request `GET /v1/organizations/spend_limits/effective`. The parameter that accepts them on this List Effective Spend Limits endpoint is `user_ids[]`. The endpoint is unavailable to Claude Console organizations.